`/plugin-dev:create-plugin`, a Claude Code command from the plugin-dev plugin, sets out in Phase 5 how Claude should build each skill. Claude gathers concrete usage examples, either from the user or from the Phase 3 design work, and plans resources in `scripts/`, `references/` and `examples/`. It then creates `skills/<skill-name>/` and writes a SKILL.md there. That file needs a third-person description with specific trigger phrases, a lean body of 1,500-2,000 words in imperative form, and references to supporting files. The skill-reviewer agent validates each finished skill.